**Token validation in a protected MCP server**

Token validation is the job of a Model Context Protocol (MCP) server acting as an OAuth resource server: it checks access tokens and doesn't issue them. Don't write this validation yourself. Use well-tested libraries for all three parts of the work, which are signature checks, claims validation, and authorization decisions. Hand-written validation is one of the common mistakes in protected MCP servers.